Being in beta does not keep Claude's between-tool-call status notes from qualifying for zero data retention, or ZDR. The feature is eligible, though the eligibility is not unconditional, because Covered Models are subject to restrictions. This describes progress updates on Claude Platform, which an app turns on in the Messages API through the `"updates"` value of `thinking.display` and the `thinking-display-updates-2026-08-18` beta.